`managed-agents/self-hosted-sandboxes/openshell-policy/ISSUES.md` is a file in the anthropics/claude-quickstarts GitHub repository. It lists the problems that turned up while running the openshell-policy reference implementation against NVIDIA OpenShell, the sandbox system in which the project runs the tools of Claude Managed Agents sessions. The list is addressed to OpenShell's maintainers, for them to confirm and fix. Every entry records what was run, what happened, what was expected, and what the repository does about it in the meantime. A named workaround can be dropped once its issue is fixed upstream.